**Q: Flint plugin installed. How do I sign in?**

Run the `/mcp` command and select "Authenticate" for Flint:

```
/mcp
```

Authentication is the step that comes after installing the Flint plugin from the Claude plugin marketplace. The plugin builds and manages websites by connecting to Flint's platform via MCP, and `/mcp` is where you authenticate for it. Once you have chosen "Authenticate" for Flint, you can start asking for site changes, either conversationally or by calling the plugin's `/flint:edit-site` skill directly.